**Case walkthrough: a founder with an individual Console account wants Claude Code numbers**

Priya is starting a company and has an individual Claude Console account. She wants to pull Claude Code usage into a script with the Claude Code Analytics API.

Her first obstacle appears before any code. The API's endpoints are part of the Admin API and demand Admin API credentials, and an individual Claude Console account can't create an Admin API key. The fix is to set up an organization, which she does on the Organization settings page of the Claude Console, at `platform.claude.com/settings/organization`.

With an organization in place, she chooses a credential. A Console Admin API key works, and so does an access token with the `org:admin` scope. A teammate suggests using a workspace key, and she declines, because keys scoped to a single workspace don't work with these endpoints. She creates a Console Admin API key and stores it in the environment variable `ANTHROPIC_ADMIN_KEY`.

Her first request is the shortest one possible:

```bash
curl "https://api.anthropic.com/v1/organizations/usage_report/claude_code?starting_at=2025-09-08" \
  -H "anthropic-version: 2026-10-21" \
  -H "x-api-key: $ANTHROPIC_ADMIN_KEY"
```

The query string holds a single parameter, `starting_at`, which names the date she wants. The `anthropic-version` header is set to `2026-10-21`, and the `x-api-key` header carries the Admin API key. Nothing else is required to get that day's Claude Code analytics for her organization.